If a product needs Claude Fable 5.2 to continue rechecking its earlier answers, its system prompt should not tell the model that previous answers are done and that only the new message deserves thought. Those instructions are the "treat that answer as done" lines written for Claude Opus 5.5 chat prompts. Products without that need may consider them, but only after testing whether Claude Fable 5.2 still reports its own errors with the lines present.